A DevOps engineer has just written project instructions for Claude Code and isn't sure they're being picked up. His home-made check is to ask Claude trick questions and guess from the answers whether it saw his notes.

Claude Code offers a direct way to confirm that `CLAUDE.md`, the instructions file it loads into every session, actually loaded. He starts a new session with Remote Control turned off and runs:

```text
/context all
```

In the output he finds the **Memory files** list and looks for `CLAUDE.md`. If the name appears there, the file loaded. Two conditions are part of the check: the session should be a new one, and Remote Control should be off when he runs the command.